**What comes back after a successful create-agent call on Bedrock? I'm writing a struct to parse it.**

A 200 response from Create Agent (`POST /anthropic/v1/agents`) in Managed Agents on Amazon Bedrock (beta) is the agent object, marked `"type": "agent"`. Its `id` looks like `agent_011CZkYpogX7uDKUyvBTophP`, and `version` is 1 for a new agent.

The configuration fields are `name`, `description`, `system`, `model`, `tools`, `skills`, `mcp_servers`, `metadata`, `multiagent` and `execution_identity`. The record-keeping fields are `created_at`, `created_by`, `updated_at`, `archived_at` and `resource_arn`.

Allow for nulls in your struct. `archived_at` is null unless the agent is archived, `multiagent` is null for a single-threaded agent, and `description` and `system` are null until set. `created_by`, `resource_arn` and `execution_identity` are nullable too.